**Decision record: per-model cost for one team's projects**

**Context.** The search team's projects carry the project tag `team` with the value `search`. The team wants two weeks of daily cost split by `model`, from the cost endpoint of the Usage and Cost Analytics API. Reporting by project tag is in beta under the header `analytics-usage-cost-2026-08-24`.

**Option A: group by tag and model.**

```
group_by[]=tags.claude_project[team]&group_by[]=model
```

Grouping by a project tag triggers the grouping limits. `model` counts as another dimension there (the only exempt ones are `claude_project_id`, project tags, `cost_type` and `token_type`), so daily buckets reach 3 days at most. Fourteen days would take five requests, and `1h` or `1m` buckets would be unavailable.

**Option B: group by tag alone.** With `time_bucket_width` at `1d` or unset, one request covers up to 31 days and up to 5 tags, and exceeding either returns `400`. It has no split by model.

**Option C: filter by tag, group by model.**

```
tags[claude_project][team][]=search&group_by[]=model
```

A request that uses the tag only as a filter falls outside the limits on grouping by project or project tag.

**Decision.** Option C, because the team needs a single tag value.

**Consequences.** The filter form starts with `tags[`, unlike the group-by form, which starts with `tags.`. It writes both `team` and `search` into the URL, so request logs can contain them, whereas options A and B put only the key there. Adding `claude_project_id` to option C's `group_by[]` later would bring back the 3-day range.